When an integration has to manage who a Zoom task is assigned to, it has three calls available. It sees the current assignees with `GET /tasks/items/{taskId}/assignees` (operation ID `GetAssigneesOfATask`) and adds assignees with `POST /tasks/items/{taskId}/assignees` (`addTasksAssignees`). Taking a person off the task uses `DELETE /tasks/items/{taskId}/assignees/{userId}` (`removeTaskAssignee`). Together these form the Assignee tag of the Zoom Tasks API in the inventory kept by the partner-built Zoom plugin for Claude.